A quality assurance tester receives a Claude Code plugin that links to the company's ticketing service and is asked to sign off on it by Friday. She needs concrete criteria for "working."

The `mcp-integration` skill in the plugin-dev plugin (anthropics/claude-plugins-official) includes a validation checklist for plugins that integrate an MCP (Model Context Protocol) server. It has seven items:

- The MCP configuration is valid JSON.
- The server URL is correct and accessible.
- Required environment variables are documented.
- Tools appear in `/mcp` output.
- Authentication works, whether by OAuth or tokens.
- Tool calls succeed from commands.
- Error cases are handled gracefully.

The `/mcp` item refers to the Claude Code command that shows all servers, including plugin-provided ones. She can go through the seven items in turn and record the result of each.